`.enabled(false)` switches off a web tool in the agent toolset of Claude Managed Agents (beta). In the Rust SDK it is called on `BetaManagedAgentsWebFetchToolConfigParams` for web fetch and on `BetaManagedAgentsWebSearchToolConfigParams` for web search, and each result goes into a separate `.add_config(...)` call.

```rust
let toolset = BetaManagedAgentsAgentToolset20260401Params::new()
    .add_config(BetaManagedAgentsWebFetchToolConfigParams::new().enabled(false))
    .add_config(BetaManagedAgentsWebSearchToolConfigParams::new().enabled(false));
```

Turn either tool on only when the job needs the web.